Suppose the Compliance API's Security posture endpoint omits an attestation on Monday, shows `not_evaluated` for that control on Tuesday, and omits the attestation again on Wednesday. Tuesday is neutral in the daily check: it adds nothing to the count and does not reset it, so Monday and Wednesday make two runs in a row. A Tuesday run that failed to read the organization would be neutral too. Those two runs are what resolve a row 10 placeholder, the stand-in kept for an attestation that has no matching stored Activity Feed activity.